Deployment `budget` updates in Claude Managed Agents (beta header `managed-agents-2026-04-01`) follow looser rules than session budget updates. On a scheduled deployment, the spending cap is accepted on both create and update, so it is not create-only. An update that sends the following clears it:

```json
{ "budget": null }
```

Clearing is not a one-way door, since a budget can be added back in a later update. Any such change takes effect from the next session the deployment fires.